**Q: Can I pick exactly which part of a Claude request gets marked for caching, rather than having it chosen for me?**

Yes, through manual cache control. The Claude API offers two approaches to prompt caching. The top-level `cache_control` parameter, which is the recommended default, automatically caches the last cacheable block in the request. When you need fine-grained control, add `"cache_control": {"type": "ephemeral"}` to specific content blocks instead of using that parameter. This Python SDK call marks the system prompt's text block:

```python
response = client.messages.create(
    model="claude-opus-5-6",
    max_tokens=16000,
    system=[{
        "type": "text",
        "text": "You are an expert on this large document...",
        "cache_control": {"type": "ephemeral"}
    }],
    messages=[{"role": "user", "content": "List the open questions"}]
)
```

Manual markers follow the same prefix-match rule: a byte change in the prefix invalidates everything after it.